**Why does the Zoom Windows Meeting SDK nest its objects four levels deep instead of exposing everything on one service?**

Each depth has its own job, according to the singleton-hierarchy guide that ships with the Zoom plugin in Anthropic's knowledge-work-plugins repository. Level 1 holds the services, such as `IMeetingService`, which manage lifecycle: they are created once and destroyed at cleanup. Level 2 holds the controllers, which group features so that each domain gets one controller. Level 3 holds helpers that provide role-based access, so a host and an attendee use different helpers. Level 4 holds batch helpers, which exist to optimize performance by replacing N individual calls with a bulk operation.